Suppose a legacy prompt opens with a line of instructions, then runs through a question, an answer and a follow-up question, separated by the Text Completions constants `HUMAN_PROMPT` and `AI_PROMPT`. Porting it to the Messages API in the `anthropic` Python SDK means cutting the string at those markers. The turns become alternating `user` and `assistant` items in `messages`, and the opening instructions, which came before the first `HUMAN_PROMPT`, are passed separately as `system=`.

```python
message = client.messages.create(
    model="claude-opus-5-6",
    max_tokens=256,
    system="You are a geography tutor.",
    messages=[
        {"role": "user", "content": "What is the capital of Peru?"},
        {"role": "assistant", "content": "Lima."},
        {"role": "user", "content": "And of Chile?"},
    ],
)
```